**Q: Does Anthropic publish anything that helps draft the selling document for a company sale?**

Yes. The Investment Banking plugin in Anthropic's anthropics/financial-services GitHub repository includes a skill called cim-builder. It structures and drafts a Confidential Information Memorandum (CIM) for sell-side mergers and acquisitions (M&A) processes, meaning work done on behalf of the seller. The skill organizes company information into a professional, investor-ready document with consistent formatting and narrative flow. The same plugin offers a command for drafting a CIM, which takes the company as its argument:

```
/cim [company]
```